**Who looks at a resumed turn that makes no sense?**

*Our service has Resumable Messages turned on, and one reply matches none of the cases we handle. Should I paste the whole payload somewhere?*

Report it by sending support the request ID of that response. Resumable Messages, the beta that lets an unfinished turn continue with a resumption token, is enabled with the `resumption-2026-10-08` beta header.

Before reporting, check whether the behavior is a known one. A 400 `invalid_request_error` whose `error.details.error_code` starts with `resumption_`, such as `resumption_token_invalid`, has a documented cause and fix. Output that shows twice in a stream is handled by skipping, in your display, deltas with `replayed: true` that you already showed, while still building the block from every delta. For a response that is still unexpected, give support its request ID.